HIPAA readiness and zero data retention each narrow the session data that the Compliance API returns. With HIPAA readiness enabled, an organization gets local session data (sessions run on users' machines or in Claude add-ins) for just two products, Cowork and Claude Code, and that data is stored for 30 days. Zero data retention works as a full exclusion: any session for which it is in effect is absent from Compliance API session transcripts.